Suppose a developer is building a model picker that lists each available Claude model together with the features it supports. The data for that list can be fetched by code: a `capabilities` object for every available model, along with that model's `max_input_tokens` and `max_tokens` values. The Claude Platform API that returns all three is the Models API.